`build-zoom-meeting-app` and `build-zoom-bot` both appear in the routing table of the `start` skill, the default entry skill of the Zoom plugin for Claude (`partner-built/zoom-plugin` in anthropics/knowledge-work-plugins). According to that table, which maps user goals to skills, `build-zoom-meeting-app` is the route when a user wants to embed or customize a Zoom meeting flow. `build-zoom-bot` is the route when the goal is a bot, a recorder or a real-time meeting processor.